**I figured generative art meant drawing a fixed picture and sprinkling some randomness over it. Is that what the algorithmic-art skill in anthropics/skills is going for?**

No, Anthropic's algorithmic-art skill rules that out directly. Its "pure generative art" principle says the work is about making "LIVING ALGORITHMS, not static images with randomness."

Two other principles in the skill point the same way. "Process over product" holds that beauty emerges from the algorithm's execution and that each run is unique. "Parametric expression" says ideas communicate through mathematical relationships, forces and behaviors, not through static composition. All three belong to the essential principles the skill sets for the algorithmic philosophy, the written statement of an aesthetic that Claude is told to produce before turning it into p5.js code.